**`anthropic_beta` and per-message effort on Amazon Bedrock InvokeModel**

`anthropic_beta` is the array in the request body that carries the beta value when per-message effort is used through the Amazon Bedrock InvokeModel API (`bedrock-runtime`). Per-message effort is the beta feature that changes Claude's effort level mid-conversation with a system message. On this API the value goes in the body instead of a header:

```json
{"anthropic_beta": ["mid-conversation-output-config-2026-07-01"]}
```

The snippet shows only that field of the body.